Sessions on Claude Code self-hosted runners can fail before they reach init, for example because of the checkout hook, git, a token, or a pre-init crash. Prometheus catches a run of such failures by summing, per namespace, the 10-minute increase of the init error counter:

```
sum by (namespace) (increase(claude_code_self_hosted_runner_session_init_errors_total[10m])) > 3
```

The sample rule built on this query, with `for: 5m` and severity `warning`, is named `ClaudeRunnerInitErrorsHigh`; the 3 is an initial value to adjust. A runner executes cloud sessions on your hosts, and self-hosted environments are in public beta for Team and Enterprise plans.